**Q: My understanding is that the deadline nudges in claude-for-legal's regulatory-legal `comments` skill only go out while we haven't made up our minds. Have I got that right?**

Yes, for its two pre-deadline reminders. The first goes out 14 days before the comment deadline on a proposed rule if the decision is still "undecided". The second goes out 3 days before the deadline if it remains undecided, and that one carries elevated urgency.

Both depend on the undecided status, so logging filing, not-filing or waived with `/regulatory-legal:comments --decide CMT-001` removes the condition that triggers them. A "filing" decision instead brings a separate prompt, for a filing reminder at the comment deadline minus 5 business days.